# Readiness checklist for dynamic workflows in Claude Managed Agents

Dynamic workflows is the Claude Managed Agents feature that lets an agent write a workflow, meaning a program that runs many agents, and start a run of it. Confirm each item before relying on it.

**Platform**
- [ ] You are on the Claude API, Claude Platform on AWS, or Claude Models on Google Cloud (Anthropic managed). The feature has beta status on all three.

**Beta header**
- [ ] You use the Managed Agents beta header value `managed-agents-2026-04-01`.

**Model**
- [ ] The model is one of these:
  - Fable: `claude-fable-5-2`, `claude-fable-5-1`, `claude-fable-5`
  - Mythos: `claude-mythos-5-2`, `claude-mythos-5-1`, `claude-mythos-5`, `claude-mythos-preview`
  - Opus: `claude-opus-5-6`, `claude-opus-5-5`, `claude-opus-5`, `claude-opus-4-8`, `claude-opus-4-7`, `claude-opus-4-6`, `claude-opus-4-5-20251101`
  - Sonnet: `claude-sonnet-5-6`, `claude-sonnet-5-5`, `claude-sonnet-5`, `claude-sonnet-4-6`
  - Haiku: `claude-haiku-5-5`, `claude-haiku-4-5-20251001`

**Agent configuration**
- [ ] The feature is turned on through `workflows`, a setting in the agent's `multiagent` block. The same setting turns it off.
- [ ] In C# or Go code, the names are capitalized: `Workflows` within `Multiagent`.

**Data retention**
- [ ] You know that workflow runs aren't eligible for zero data retention (ZDR), unless you use self-hosted Managed Agents under Legacy ZDR.
- [ ] You know that a session is a stateful resource, so its transcript persists until you delete it.